Before writing automation that manages Claude's settings for Slack channels, confirm that your organization is a Claude Enterprise organization, because no other kind is eligible. Expect beta status too, and note the beta header value `experimental-claude-tag-2026-10-21`. These conditions describe the Claude Tag API, the interface that pipeline scripts or a Terraform configuration call.